**Q: I've heard srt has a Windows mode with no install step and no separate sandbox account. Is that true, and what's the catch?**

It is true. The Anthropic Sandbox Runtime (srt) has an experimental MXC backend, selected with `windows.backend: 'mxc'`. It runs commands in an MXC BaseContainer, where the operating system applies the filesystem and network policy for each command. Because the OS does the enforcement, there is no install step, no sandbox user and no changes to ACLs (access control lists).

The requirement is a Windows build with the BaseContainer tier. MXC also has AppContainer tiers, but srt never uses them. The backend is opt-in as well, since `windows.backend` defaults to `'srt-win'`.